A student building his first connector between an LLM and a campus events feed started with the newest TypeScript package. He has now found an older code sample that seems to do what he needs and is tempted to paste it in.

The import lines tell him whether it fits. Anthropic's mcp-builder skill, in the anthropics/skills GitHub repository, warns against mixing v1 and v2 of the MCP (Model Context Protocol) TypeScript SDK in one project, because v1 code samples don't apply to v2. A v1 sample is recognizable by imports from this path:

```
@modelcontextprotocol/sdk/...
```

His project uses v2, `@modelcontextprotocol/server`, which the skill calls the current stable release and the choice for new servers. A sample with those v1 imports should stay out of it. The skill says to pick one version before writing code.